**I'm new to this. I have an eval for my Claude app and want to test a pile of speed-ups against each other. What do I need to decide before I start comparing?**

That exercise is a measured latency search, and it fixes five decision rules in advance:

1. The wait you are optimizing, and at which percentile.
2. What clears the quality bar, with its number.
3. The cost limit per task.
4. What counts as a difference in seconds.
5. How a tie is settled.

Run your current setup alone first, twice over the same tasks, so that you know the noise in seconds and in quality. Then write all five rules in the report file, numbers included, before the first comparison.